Keeping external contacts current in Zoom Phone involves up to five granular OAuth scopes, one per operation: list, get details, add, update and delete. Listing uses the plural resource name with a `list_` prefix, and the other four use the singular `external_contact`. Shown here with `:admin`, each is also available with `:master`. The `oauth` skill of the Zoom plugin for Claude, in anthropics/knowledge-work-plugins, groups them as External Contacts.

```
phone:read:list_external_contacts:admin
phone:read:external_contact:admin
phone:write:external_contact:admin
phone:update:external_contact:admin
phone:delete:external_contact:admin
```